The Saypage plugin's listing in the Claude marketplace shows its skills under the heading "What's included". Among them are carousel-post, comment-replies, content-calendar, dm-writing, funnel-review and instagram-caption. Each name points to an Instagram task: building carousels, answering comments, planning the week's posts, writing direct messages, reviewing keyword funnels and writing captions.